Every proposal from the nonprofit's budgeting agent goes into a file called `plan.md`, and every run overwrites the previous one. Grace, the volunteer who coded it, wants the board to compare versions before approving any of them.

The `save_plan_to_file` helper in the Claude Cookbook chief of staff notebook (September 2025) stores plans produced in plan mode, the Claude Agent SDK (Python) setting in which an agent plans without executing. It names each Markdown file by timestamp with the pattern `plan_%Y%m%d_%H%M%S.md`. The output directory defaults to `chief_of_staff_agent/plans` and is created with `mkdir(exist_ok=True)`. The helper returns the saved file's `Path`, which Grace can log or pass along. This shortened version omits the metadata header and footer:

```python
from datetime import datetime
from pathlib import Path

def save_plan_to_file(plan_content, output_dir="chief_of_staff_agent/plans"):
    plans_dir = Path(output_dir)
    plans_dir.mkdir(exist_ok=True)
    timestamp = datetime.now().strftime("%Y%m%d_%H%M%S")
    plan_file = plans_dir / f"plan_{timestamp}.md"
    with open(plan_file, "w") as f:
        f.write(plan_content)
    return plan_file
```